An e-commerce company's platform team wrote one check for declined requests and placed it around the live product-question chat. Since then, other teams have added an overnight job that rewrites thousands of product descriptions and an agent that investigates supplier issues. Nobody added a similar check there, on the assumption that Claude declines only in chat.

That assumption leaves gaps. On Claude Platform a refusal, which is a request that Claude declined, can also show up in batches, threads, compaction and Managed Agents. If the overnight job runs as a batch and the supplier agent runs on Managed Agents, both need handling for refusals, as does any code that uses threads or compaction.

Anthropic's Refusal responses reference covers the fields of a refusal, when it arrives, and how it appears in each of those four places, so each check can be written against the right form.